Where should an AI model look first in a codebase that is already in production? Findings are most likely to matter in three places: parsers of untrusted input, logic that makes authentication or authorization decisions, and anything the internet can reach. Old code also deserves a scan, because code that predates today's review practices or has lost its original authors often went longest without scrutiny and stands to benefit most. Anthropic recommends this ordering by exposure, with legacy code included, in "Preparing your security program for AI-accelerated offense."